**`scope_id` in Files API list requests**

`scope_id` narrows a Files API file list so that it contains only the files of one Managed Agents session. It applies under a Managed Agents beta header. Because it is a Files feature in beta, SDK code uses it through the beta namespace and passes the Managed Agents beta. In the Python SDK, the namespace is `client.beta.files` and the beta goes in `betas`.